**To approve a custom tool call in Claude Managed Agents, I put its ID in `custom_tool_use_id`, same as for the result, correct?**

That field belongs to the result event only. An approval is a `user.tool_confirmation` event, which identifies its call with `tool_use_id` and carries a `result` of `"allow"` or `"deny"`. Anthropic's TypeScript reference loop uses `tool_use_id` there for custom, built-in and MCP calls alike. The tool's output goes in a `user.custom_tool_result` event, and that one uses `custom_tool_use_id`.

```typescript
// Approval
{ type: "user.tool_confirmation", tool_use_id: call.id, result: "allow" }

// Result
{
  type: "user.custom_tool_result",
  custom_tool_use_id: call.id,
  content: [{ type: "text", text: "done" }],
  is_error: false
}
```

Both fields hold the same value, the `id` of the tool call event.